**`Job 12 has finished.` as a final result**

`Job 12 has finished.` is an example of the short `content` that closes an async tool call on the Claude API when a running result has already delivered the last of the output. The call still gets a final result even though nothing new remains to be said. A `completed` result without any `content` is accepted by the API as well. It is the weaker choice, because Claude might then call `wait` expecting further output.